**Q: Anthropic flagged one of our messages for review. What's the quickest way to pull it up from a terminal?**

Call Get Review Item, part of the Claude API's beta Compliance API. It is a `GET` on `/v1/compliance/review/items/{item_id}`, and it returns the flagged message with its request and response:

```bash
curl https://api.anthropic.com/v1/compliance/review/items/$ITEM_ID \
    -H 'anthropic-version: 2026-10-21' \
    -H "Authorization: Bearer $ANTHROPIC_API_KEY"
```

Set `ITEM_ID` to the message's ID, such as `msg_...`, as the client received it or as a review case lists it. If the message was recorded with a user profile, also send that profile's ID (`uprof_...`) in the `anthropic-user-profile-id` header. A 404 means the message doesn't exist, isn't flagged or can't be read with your credential.